**Pull request description: cleanup job for unwanted plugins**

*Purpose.* This change adds a job that removes plugins flagged as obsolete in our Claude Enterprise organization. It calls the Plugins API with an Enterprise Admin API key that carries `read:plugins` and `write:plugins`.

*Why departed members are included.* Taking a member out of the organization leaves their plugins in the inventory under their `user_id`, and those plugins can remain even after the account is deleted. The job therefore looks them up with the `owner_user_id` filter and lists them for a reviewer.

*Routing.* The job checks `owner.type`, which says whose marketplace (plugin container) a plugin lives in, and then the marketplace's source.

| `owner.type` | Marketplace source | Action |
| --- | --- | --- |
| `organization` | `manual` | `DELETE /v1/organizations/plugins/{plugin_id}` |
| `user` | `manual` | Same request, after review |
| Either | `github`, `gitlab` or `public_git` | No request; open a task for the repository |

The last row exists because the API cannot delete plugins from a synchronized marketplace, and nothing can be uploaded to one: the next synchronization would reverse either change. The removal has to be made in the Git repository that the marketplace's owner connected.

*Review output.* For a `user` plugin, which sits in one member's personal marketplace, the job reads the details and downloads the files. It also reads the shares, which say who can use the plugin. For an `organization` plugin it reads the installation settings, which play that role instead.

*Deliberately left out.* An earlier draft replaced a member's plugin with an empty version. Uploading a version to a member-owned plugin returns `403`, and so does choosing its served version. The owning member alone controls the served version and the shares, in claude.ai.